At a music school, a teacher opens the school's Android lesson app, enters the room, and finds that her own camera and microphone never come on. The school's part-time programmer, who built the app with the Zoom Video SDK, needs to know where to look.

For local video or audio that does not start, the Zoom plugin's Android troubleshooting guide, part of Anthropic's knowledge-work-plugins repository, gives two checks. One is on the device: look at the app's runtime permissions and at the operating system's privacy controls. The other is in the code's ordering. The guide says to "Ensure start media calls happen after join success." The programmer should therefore look at the teacher's phone settings and then confirm that the app starts video and audio only once the join has succeeded, not while it is still in progress.